The quarter has closed, and a warehouse operations lead has to write up how each of his shift supervisors did. He has the targets they agreed on three months ago and a pile of comments from colleagues, but he is stuck on turning them into a readable summary.

Performance reviews are one of the uses that the Claude marketplace listing gives for the Human Resources plugin, a plugin for people operations. The example prompt on the listing matches his task closely: "Draft a performance review summary based on this quarter's goals and feedback". The prompt names the two things the draft should rest on, the quarter's goals and the feedback, and asks for a summary as the result.

He adds the Human Resources plugin with the "Add to Claude" button on its marketplace page and then gives Claude that request.